An operations manager attached a dozen skills for Claude to use in her company's Slack channels. She suspects several are never touched, and so far her only method has been scrolling through threads and tallying by hand.

Claude Tag, through which Claude works in Slack channels, has an analytics view for this. The Claude Code 2.1.311 release of October 26, 2026 added a Skills view to Claude Tag analytics. It shows how often Claude runs each attached skill in Slack channels and which skills go unused. The same release added Usage links in admin settings. She opens Claude Tag analytics, goes to the Skills view, and reads the run frequency for each skill. The unused ones are identified there, which gives her a list to discuss with the teams that asked for them.